**When a tabular review finishes, will I have any idea how much checking is left for my associates?**

Yes, that is what the closing summary covers. The `tabular-review` skill in the `corporate-legal` plugin of Anthropic's `anthropics/claude-for-legal` repository ends by reporting the verification workload as per-column counts of three cell states. A `not_present` cell means the document was read and the clause is not there, `unclear` means something is there but can't be classified confidently, and `needs_review` means something was found but a human must make the call. The summary also lists the flagged columns and says where the files are. It includes a reminder that every cell is a lead, not a finding.